Every Monday a warehouse coordinator downloads a fresh inventory file and pastes it over last week's tab. When a colleague asks why a count changed, he has nothing to compare against, because the older data is gone.

The skill built for this situation is `google-sheets-csv-import-and-reconciliation`, part of the Google Sheets Skills - Automations.app plugin in the Claude marketplace. It is for planning Google Sheets imports and reconciling new and prior exports while keeping an auditable raw snapshot. Reconciling here means comparing the new export with the earlier one, and a raw snapshot is a copy of the data as it arrived. Applied to his Monday routine, the skill covers planning the import, comparing this week's file with last week's, and keeping a raw copy that can be audited when a colleague asks about a count.